**What do I need in the URL to download one version of a Code Artifact through the Compliance API?**

Two values, both strings in the path. The Compliance API endpoint Download Code Artifact Version Content has this route:

```
GET /v1/compliance/apps/code/artifacts/{artifact_id}/versions/{version_id}
```

Replace `{artifact_id}` with the Artifact's ID and `{version_id}` with the identifier of the version you want. Those are its only path parameters, so the first one picks the Artifact and the second picks which of its versions gets streamed back as the response body. A `404` can point at either value: the Artifact may not exist or be readable by your API key, or the version may no longer be kept. The same status also appears when the organization's customer-managed encryption key can't be used.